**A Case arrived Friday. Do we get seven business days to answer, and where does the answer go?**

The limit is 7 calendar days from the Case's arrival, so weekends count. For Enterprise Frontier Safeguards (EFS) on Amazon Bedrock, a Safety Case is a file of flagged transcripts to investigate. Whoever holds the bucket answers it by saving `review-responses/CASE_ID.json`, with the Case's ID in place of `CASE_ID`. A finding of no violation looks like this:

```json
{
  "schema_version": 1,
  "case_id": "<id from the Case file>",
  "submitted_at": "2026-12-17T19:12:40Z",
  "determination": "no_violation",
  "policy_categories": [],
  "verdicts": []
}
```

Use only these six fields. A response that includes any other field is dropped.